`tags[0]` has a special role in hillclimb state schema v2, the claude-api skill's eval report format. On an `Example` (one row of the eval set), the optional `tags` array is ordered, and its first entry is the primary grouping key by which the report UI clusters rows. Later entries act as secondary filters. In schema v1 a singular `category` field did the grouping, and `tags[0]` replaces it. Because position carries meaning, reordering the array changes which cluster a row lands in.